# mcpdod endpoints by platform

`mcpdod`, the background daemon that holds connections for the MCP Inspector's mcpdo tool (v2), listens on a local endpoint that depends on the operating system. On macOS and Linux it is a Unix socket, `mcpdod.sock`, inside the daemon directory, which defaults to `~/.mcp-inspector`. On Windows it is a named pipe, `\\.\pipe\mcp-conn-<hash>`, derived from the daemon directory. No directory permissions surround that pipe, so the daemon's bearer token is the guard there. The daemon opens no TCP port on any platform.